Standards grounding is required whether an English language arts lesson reaches Claude as an uploaded file or as a link. Retrieving the linked page finishes only Step 1 of the workflow, and Step 2, "Ground in standards", still has to follow. Leaving out that second step counts as a critical failure, equally so in the URL case and the upload case, according to `references/ela.md` in Anthropic's `k12-lesson-differentiation` skill.